**Q: How much will I be asked when I describe a report to the report-builder skill, and how much gets worked out from my wording?**

A sample weekly spec in the skill's reference, part of Anthropic's Small Business plugin, shows the difference between inferring and asking. The example owner says: "Every Monday: sales by location vs last year, AR aging, labor percent."

The metric, grouping and comparison came straight from that sentence. Only two points needed a clarifying question. One was the labor denominator, confirmed as revenue rather than total costs. The other was the grouping for AR (accounts receivable) aging, which was set as company-wide instead of split by location. Both answers appear in the Notes field of the report spec, the saved definition of the report.